`view` and `create` are the commands for reading and for writing whole files in the Claude API's text editor tool (`text_editor_20250728`). Given a `path` and an optional `view_range`, `view` returns file contents or a directory listing. Given a `path` and `file_text`, `create` creates the file or overwrites it with `file_text`, and the application should make a backup if the file already exists. For both commands, the application first confirms that `path` stays inside the project root.